**Is Claude Cowork a different AI from the Claude I normally chat with?**

No. Claude Chat and Claude Cowork are two ways of working with the same Claude, and they differ in how the work is organized. Chat is a conversation: you write a message, Claude answers, and you steer what happens next, turn by turn. Cowork is a delegation: you describe the goal, Claude works across your files and tools, and you come back to a finished result. Choosing between them is a choice about whether you want to guide each step yourself in Chat or hand off the whole job in Cowork.